A CLAUDE.md file that lists only basic commands and describes no workflow earns 10 of 20 points. Having few commands, with many absent, drops that to 5, and documenting none gives 0. Covering most commands while leaving out some context brings 15. Reaching 20 takes every essential command documented with context, including build, test, lint and deploy, along with a clear development workflow and documented common operations. The criterion measuring this is Commands/Workflows, from the claude-md-improver skill's rubric in the CLAUDE.md Management plugin.